**My shell has Admin API keys for several Anthropic organizations. What's the damage if I attach an EFS bucket with the wrong one?**

Assume you can't undo it. In Enterprise Frontier Safeguards (EFS, in beta), the first attach request that succeeds ties a customer-owned S3 bucket to the organization that the key or token belongs to. The tie covers the bucket, its name, its KMS key, and its IAM roles, and you should treat it as permanent.

Switching to the Claude Console doesn't avoid this: selecting a bucket for a workspace there ties it to the organization you're signed in to. Before either action, confirm that you are working in the organization whose workspaces will use the bucket. For a script, that means checking which key or token it loads before the attach request goes out.